Each command in the Claude for commerce plugin for Claude Code matches a particular need. Claude for commerce is an open-source blueprint for shopping and merchant agents, and its plugin offers these four:

| Command | Use it for |
| --- | --- |
| `/scaffold-commerce-agent` | A new agent |
| `/add-commerce-flow` | One more flow on an existing agent |
| `/author-commerce-evals` | An eval suite |
| `/review-commerce-agent` | An agent you already run |

Taken as a set, they carry a project from nothing to a tested agent.